# Defects at the joins: the chain-seams guide

Anthropic's Small Business plugin bundles 44 skills, and its commands chain skills into steps that run in sequence. The file `small-business/shared/chain-seams.md`, in the GitHub repository anthropics/knowledge-work-plugins, catalogues a class of defect that cannot be found by inspecting any one skill. These defects appear only when a command runs end to end. In the guide's words, "A chain is not its steps. It is the joins between them, and the joins are where the wrong answers live."

The guide lists three shapes of defect, in the order they bite.

The first is a single number shared between two skills that measure different universes. Passing a figure from Step 1 into Step 2 so that "both halves steer by one number" is correct when both halves measure the same thing and catastrophic when they do not. In the guide's example, a coffee roaster's whole-company QuickBooks revenue is given to a growth skill, although the ads could reach only the far smaller Shopify online revenue. The reported ad return comes out huge and fictional.

The second is a recurring cadence that the owner was told about but that nobody actually set.

The third is a time that is wrong by hours. The guide observes that no skill in the plugin has any time-zone rule, even though briefs, invites and reminders all print times. Its illustration is one calendar whose events carry a -04:00 offset, a `timeZone` field of America/Los_Angeles and a calendar default of America/New_York, for a business located in Portland. A brief that printed the wall-clock digits from that calendar would be three hours off.